**Is `audience` worth setting on a Kubernetes federation rule for the Claude API, and where else does the value go?**

Always set it, and set it in two places with identical values. Requiring `audience` on a Workload Identity Federation rule makes Anthropic reject the cluster's default-audience tokens, which all pods already carry. The first place is the rule's `match` block:

```json
"match": {
  "subject_prefix": "system:serviceaccount:inference:inference-worker",
  "audience": "https://api.anthropic.com"
}
```

The second is the pod's `serviceAccountToken` projection, which writes the JWT that gets exchanged for an Anthropic access token:

```yaml
- serviceAccountToken:
    audience: https://api.anthropic.com
    expirationSeconds: 600
    path: token
```

A token from this projection carries `aud: ["https://api.anthropic.com"]`, which agrees with the rule.